**Q: Multi-step job, several Agent Skills involved. I have to pick which one runs at each step, correct?**

That is not how Anthropic describes it. Agent Skills, the reusable capabilities that package instructions and resources for Claude in folders, can be combined for multi-step workflows, and choosing among them is left to Claude. In Anthropic's words, "Claude uses what's needed, when it's needed—no manual selection required." If a job involves analyzing data and then creating a document, and you have a skill for each part, Claude draws on each one at the point where it is needed. You do not have to select the skill for each step by hand.